**Q: I'm new to running agents and I often can't tell why one did what it did. Can Meko show me what happened?**

Meko has a feature for this. The plugin, listed in the Claude marketplace, stores agent traces, which are records of what an agent thought or did. The traces are kept in a visual portal where users can look at them. According to Meko's listing, the portal lets users see an agent's thinking or actions both during conversations and during agentic work. Traces are stored in addition to the saved conversations, searchable memory and hosted knowledge base that Meko also provides.